# Incident review: two stalls during a Kubernetes rollback

This review follows a hypothetical rollback of self-hosted Claude Managed Agents on an autoscaled Kubernetes cluster. The databases had been swapped, all servers were stopped, and the encryption key had been rotated after the backup.

**Preparation.** Because of the rotation, the operator put two values in the server's Secret. `CMA_STORE__CREDENTIALS_ENCRYPTION_KEYS_RETIRING` received the backup-time key, and `CMA_STORE__CREDENTIALS_ENCRYPTION_KEY` received the newest one.

**The command.** Sandboxes stay down at this stage so that restored records can be corrected first. The operator therefore deployed only the server chart, from the old archive's top directory:

```bash
helm upgrade cma-server kubernetes/server/chart --namespace cma-server -f cma-server-values.yaml --wait
```

Had the old release been earlier than 0.16.0, its earlier service and command names would have applied from this point.

**First stall.** No server came up. Under autoscaling, the usual `helm upgrade` does not start servers that are stopped, and the separate two-step procedure for autoscaled servers is what starts them.

**Second stall.** The servers became ready, yet the command failed. The thing to check for this symptom is the dispatcher's environment key, which might be newer than the backup. The dispatcher is the component that manages sandboxes.

**Recovery.** With the server up, the operator forwarded its port in the first terminal and left that command running:

```bash
server=$(kubectl -n cma-server get deployment -l anthropic.com/role=server -o jsonpath='{.items[*].metadata.name}')
kubectl -n cma-server port-forward --address 127.0.0.1 svc/$server 8400:8400
```

All record corrections then took place in a second terminal, with the client pointed at the server.